`anthropic::types::messages` is the module of the Anthropic Rust SDK that supplies `ContentBlockParam` and `DocumentBlockParam`, the types used for a message's text block and for its reference to an uploaded document. `Upload`, the type passed to the Files API when a file is sent, is not imported from that module. It comes straight from the `anthropic` crate root.

```rust
use anthropic::Upload;
use anthropic::types::messages::{ContentBlockParam, DocumentBlockParam};
```